# Which Record Heartbeat request fits your platform?

Record Heartbeat is the beta Managed Agents endpoint that maintains the lease on a work item in a self-hosted sandbox environment.

**First question: do you need to call it at all?** You do not need to invoke it directly. The pre-built environment worker provided in the SDKs and CLI orchestrates sessions with self-hosted sandbox environments and calls the environment work endpoints, this one included, automatically. The requests below are for reference.

**Second question: where does your traffic go?** All three forms end in `/v1/environments/$ENVIRONMENT_ID/work/$WORK_ID/heartbeat` and send the same version and beta headers. The host and the authentication differ.

*On the Claude API*, use an API key as a bearer token in a POST without a body:

```bash
curl https://api.anthropic.com/v1/environments/$ENVIRONMENT_ID/work/$WORK_ID/heartbeat \
    -X POST \
    -H 'Content-Length: 0' \
    -H 'anthropic-version: 2026-10-21' \
    -H 'anthropic-beta: managed-agents-2026-04-01' \
    -H "Authorization: Bearer $ANTHROPIC_API_KEY"
```

*On Claude Platform on AWS*, sign the request with SigV4 and name the workspace in the `anthropic-workspace-id` header:

```bash
curl https://aws-external-anthropic.$AWS_REGION.api.aws/v1/environments/$ENVIRONMENT_ID/work/$WORK_ID/heartbeat \
    -X POST \
    -H 'anthropic-version: 2026-10-21' \
    -H 'anthropic-beta: managed-agents-2026-04-01' \
    --aws-sigv4 "aws:amz:$AWS_REGION:aws-external-anthropic" \
    --user "$AWS_ACCESS_KEY_ID:$AWS_SECRET_ACCESS_KEY" \
    -H "x-amz-security-token: $AWS_SESSION_TOKEN" \
    -H "anthropic-workspace-id: $ANTHROPIC_AWS_WORKSPACE_ID"
```

*On Google Cloud (Anthropic managed)*, put the project and workspace in the URL and use a `gcloud` access token:

```bash
curl https://claude.googleapis.com/v1/projects/$ANTHROPIC_GOOGLE_CLOUD_PROJECT/locations/global/workspaces/$ANTHROPIC_GOOGLE_CLOUD_WORKSPACE_ID/invoke/v1/environments/$ENVIRONMENT_ID/work/$WORK_ID/heartbeat \
    -X POST \
    -H 'Content-Length: 0' \
    -H 'anthropic-version: 2026-10-21' \
    -H 'anthropic-beta: managed-agents-2026-04-01' \
    -H "Authorization: Bearer $(gcloud auth application-default print-access-token)"
```

The workspace ID is the detail that moves between the two cloud platforms: AWS carries it as a header, and Google Cloud carries it as a path segment before `/invoke`. The AWS host also contains the region, while the Google Cloud path uses `locations/global`.